**Recipe: two tasks, one browser driver (Python, beta)**

You have two questions for a browser agent and want a single driver to handle both. The browser toolset in Anthropic's Python SDK allows this, because the tool runner, the helper that runs the agentic loop, never closes the toolset it is given. A driver is the component that operates the browser, and one instance can serve several runs.

The quickest route is a driver from a provider, which keeps the agent to a few lines of code. `example_browser_provider` and `ExampleBrowser` below are made up. Substitute a real provider's package and driver class, and set them up as that provider describes.

```python
from anthropic import Anthropic
from example_browser_provider import ExampleBrowser  # made-up provider

tasks = [
    "Open example.com and tell me its heading.",
    "Open example.com and list its links.",
]

client = Anthropic()
with ExampleBrowser() as browser:
    for task in tasks:
        runner = client.beta.messages.tool_runner(
            model="claude-opus-5-6",
            max_tokens=1024,
            tools=[browser],
            messages=[{"role": "user", "content": task}],
        )
        for message in runner:
            print(message)
```

Three details matter.

- **What goes in `tools`.** The entry is the driver instance itself, as in `tools=[browser]`.
- **Where the loop sits.** `for message in runner` stays inside the `with` block, so the driver is still open while each run proceeds.
- **Who closes the driver.** You do. When the first runner finishes, `browser` remains open for the second. The `with` statement bounds the instance's life, and it ends after the last task.

If no provider offers a driver that suits the job, you can write one with a browser automation library such as Playwright. That is the advanced path, and it comes second.